# Pre-flight checklist: running a TypeScript computer toolset agent

Work through this list before starting an agent whose desktop driver extends `BetaAbstractComputerToolset20260801`, the beta class for the computer use tool in the Claude TypeScript SDK. In the code, `MyDesktop` is the driver, `display` wraps the desktop, and `askUser()` is your own function that asks a person.

```typescript
const client = new Anthropic();
const desktop = new MyDesktop(display, {
  confirm: (ctx) => askUser(`Allow the "${ctx.member}" tool?`)
});
try {
  const runner = client.beta.messages.toolRunner({
    model: "claude-opus-5-6",
    max_tokens: 1024,
    tools: [desktop],
    messages: [{ role: "user", content: "Open the text editor and type a greeting." }]
  });
  for await (const message of runner) {
    console.log(message);
  }
} finally {
  await desktop.close();
}
```

**Approval**
- [ ] `confirm` is passed. A driver with `type` and `key` requires it unless `configs` turns those tools off.
- [ ] Someone is available to answer. The callback above prompts before every call the driver runs and names the tool through `ctx.member`.
- [ ] The toolset's safety steps have been read, unless the target is a throwaway machine.

**Images**
- [ ] One size is set for full screenshots and cannot change mid-session.
- [ ] That size shares the display's aspect ratio, such as 1280x720 for 2560x1440.
- [ ] The driver scales screenshots and `zoom` images itself. The SDK leaves images alone, and the Claude API rejects one that is over the model's limits, which ends the run.
- [ ] Long runs are accounted for. A request with more than 20 images faces a stricter limit on each image.

**Wiring and shutdown**
- [ ] The instance itself appears in `tools`.
- [ ] `await desktop.close()` sits in `finally`, around the `for await` loop.
- [ ] The `close()` override awaits `super.close()` first and closes the display second, so no call is still using the desktop at that moment.